A sales team's lead-ranking tool runs on Claude, and its developer is trimming what each request costs over several days. Her only reminder of that aim is a sticky note, which a restarted session can't read.

The `/claude-api hillclimb` workflow, which iterates on a Claude app against a fixed eval, stores the aim in its state file, `_state.json`, as a `goal` object:

```json
"goal": {"target": "cost_usd", "direction": "lower", "hold": ["accuracy"]}
```

The `target` key names the metric to move, `direction` says which way, and `hold` lists the metrics to keep steady. This example lowers cost while holding accuracy. Without the record, a resumed session can silently revert to climbing the score, so her later rounds might chase ranking accuracy instead of savings. Because the goal is cost, `cost_usd` must also appear in the file's `perf_fields`.